The connection check for a Claude Enterprise MCP tunnel searches the tunnel client's log for `relay authenticated`, and each unexpected result has a next step. No log lines in the first seconds calls for a second search. If `relay authenticated` is still absent, follow the case called "The tunnel client never connects". A route name missing from those lines means you add the route. A Helm pod that stays below `2/2` belongs under "A rollout doesn't finish".